**Does Canopy force issues through a fixed order, like To Do, then In Progress, then Done?**

No. Canopy is the JIRA-like project management app specified in `prompts/canopy/BUILD_PLAN.md`, a file in Anthropic's archived riv2025-long-horizon-coding-agent-demo repository, which was built for the AWS re:Invent 2025 demo. Its workflow rules say: "By default, any status can transition to any other." The plan lists four default statuses, To Do, In Progress, In Review and Done, and under that default an issue can move between any two of them. A To Do issue can go straight to Done, and a Done issue can return to In Progress. The wording is "by default", so it describes Canopy's starting behavior.